**What's the safe sequence for swapping the Slack channel behind a Claude Tag Terraform resource, and is there a gap in service?**

Plan three applies on `anthropic_beta_claude_tag_slack_channel`, part of the Claude Tag beta for Claude Enterprise organizations:

1. Set `deletion_protection = false`, and add `enabled = false` if Claude is on in the old channel.
2. Put the new channel's IDs in `slack`. This replaces the resource and permanently removes the old channel from Claude Tag.
3. Set `deletion_protection = true` and the `enabled` value that the new channel needs.

A gap can occur. When the first apply sets `enabled = false`, Claude stays off in the new channel from the second apply until the third.